Naming each case and announcing upfront which case carries the content is how the math-olympiad skill, a plugin in Anthropic's claude-plugins-official repository, wants case analysis repaired in a verified proof. The repair applies when an argument branches without explanation, for instance into five cases, leaving it unclear why the number is five or how the cases differ. The skill's presentation guide asks its presentation agent to catch this fault, which it calls an unlabeled case split.